A history filter that keeps blocks of type `thinking` and discards the redacted ones can break a Claude API conversation. Removing one block from a run counts as a modification, just as an edit or a new order does. Assistant turns should go back whole, with `redacted_thinking` blocks in place. Otherwise the API answers with a 400 error: "`thinking` or `redacted_thinking` blocks in the latest assistant message cannot be modified. These blocks must remain as they were in the original response."